An accounting firm uses Claude Platform for an internal tool that categorizes expenses. The developer, who holds the Organization Admin role in the applying organization, has collected the company's details and is looking for where to request Anthropic's approval.

The Enterprise Frontier Safeguards (EFS, in beta) application lives in the Verification Portal, Anthropic's site for applying to programs. On Claude Platform, the steps are:

1. Open https://portal.anthropic.com/programs/efs-application and sign in with a Console account. Anyone creating an account at this point selects **Company or organization**.
2. Select the organization that applies.
3. Click **Start application** and follow the prompts.

The firm applies once for the whole company, so in step 2 he picks the organization where it plans to use EFS. An individual account can't apply.